A designer mocks up a quiz-show layout for Zoom with contestants framed in circles, but some of the client's staff are still on Zoom client 5.11.0. He needs to know whether that shape is available to them.

A cutout is the shape in which the Zoom Apps SDK Layers API draws a participant's video. According to the version history in the Layers API reference of the Zoom plugin's zoom-apps-sdk skill (anthropics/knowledge-work-plugins), the core Layers API arrived in Zoom client 5.9.0. `cutout: "person"`, which removes the background, followed in 5.9.3, and `cutout: "rectangle"` in 5.11.0. The `"circle"`, `"square"` and `"verticalRectangle"` cutouts came in 5.11.3. All of these are listed with SDK version 0.16.

Circles therefore need client 5.11.3 or later. For staff on 5.11.0, the designer can choose `"person"` or `"rectangle"`.